**A colleague told me the Claude Pricing page shows only standard input and output prices, and that discounts for batch jobs or cached prompts are kept somewhere else. True?**

No, your colleague is mistaken. The Pricing page on Claude Platform, https://platform.claude.com/docs/en/about-claude/pricing, holds the full price list, and that list includes both batch discounts and prompt caching rates.

For a sense of what those items look like, take Claude Mythos 5, which is open only to verified organizations. Its base prices are $10 per million input tokens (MTok) and $50 per MTok of output. Batch API requests get a 50% discount on both. A 5-minute cache write costs $12.50 / MTok, a 1-hour cache write $20 / MTok, and a cache read $1 / MTok. Cache read pricing differs by model, so check the Pricing page for each model you use.